"The risk lives in the use case, not in the tool" is the reasoning behind a recommendation that humanitarian organizations run a privacy impact assessment on every real AI use case before they scale it. The same guidance says early efforts should be small and bounded, with data protection handled first. It was offered in Anthropic's "Claude for Nonprofits" Q&A by Nayid Orozco, who runs the Claude deployment at Prosper Global.